To tell an MCP server over stdio that request `"123"` should stop, and to give it a short explanation for a log or a display, a client puts the ID in `requestId` and the explanation in `reason`. Only the ID is needed, since `reason` is optional. Under the Model Context Protocol (MCP) 2026-07-28 specification, both fields go in the `params` of a JSON-RPC notification whose method is `notifications/cancelled`:

```json
{"jsonrpc": "2.0", "method": "notifications/cancelled", "params": {"requestId": "123", "reason": "User requested cancellation"}}
```

A client on Streamable HTTP closes the SSE response stream instead of sending this notification.